Build 16.0.13127.20296 is the minimum for PowerPoint on Windows, where a Microsoft 365 subscription is also required. Version 16.46 is the minimum for PowerPoint on Mac, together with macOS 13.3 or later. PowerPoint on the web is supported as well. These are the supported versions for Claude for PowerPoint, the add-in that puts Claude inside PowerPoint.